# Worked example: a two-page app with the Workiom plugin for Claude

**The situation.** A team keeps a list of tasks in a Workiom workspace. It wants one page that shows the tasks and a second page for adding new ones. The question is whether the Workiom plugin in the Claude marketplace (claude.com/marketplace/plugins/workiom) describes this kind of app, and which part of the plugin does what.

**Does the request fit?** The plugin exists to build and publish Workiom vibe apps, which are self-contained pages that run inside a workspace. According to the marketplace listing, they both read and write the workspace's lists, so showing tasks and adding tasks each fall within the description.

**Are two pages allowed?** Yes. A vibe app is a static web app of one page or several, together with whatever assets it needs.

**Which component generates it?** Of the two components included in the plugin, `workiom-vibe-apps` is the one that generates vibe apps. The other is a connector, named Workiom, which connects to `mcp.workiom.com`.

**Where does it run?** A vibe app runs inside a Workiom tenant, at an address that follows this pattern:

```
{tenant}.workiom.com/vibe/{appId}/
```

The tenant fills the first placeholder, as the subdomain of `workiom.com`. The app's identifier fills the second, after the `/vibe/` segment of the path.

**Whose session touches the list?** Vibe apps use the viewer's own session. When one team member opens the app and adds a task, the write uses that person's session. When a colleague opens it to look through the tasks, the read uses the colleague's session.